A plugin that Devon's data engineering group relied on has disappeared from their Claude Code setup, and he has been comparing old screenshots to work out when it was dropped.

The Compliance API activity feed (`GET /v1/compliance/activities`) is a better place to look. When a Claude Code agent proxy profile's configuration changes, the feed records `ccr_agent_proxy_profile_updated`, and that activity's optional `plugin_ids_removed` array lists the plugins the update took off the profile. It follows the same rules as `plugin_ids_added`: identifiers such as `"plugin_01HX..."` appear in sorted order, and at most 100 are included.

An empty array does not prove that nothing was removed. The list may also be empty for an organization that uses customer-managed encryption keys, or when that is not known. Devon should check `plugin_ids_incomplete`, which signals that either list may omit changed plugins.